# Worked example: a three-step load scenario in the MCP Inspector

Suppose an MCP server mostly answers searches, sometimes serves a readme resource and occasionally returns a prompt. A load test against one tool with fixed arguments misses that mix. A scenario in the MCP Inspector CLI models it as weighted steps. Save this as `scenario.json`:

```json
{
  "steps": [
    {
      "name": "search",
      "method": "tools/call",
      "tool": "search",
      "args": { "query": "mcp" },
      "weight": 7
    },
    { "method": "resources/read", "uri": "docs://readme", "weight": 2 },
    {
      "method": "prompts/get",
      "prompt": "summarize",
      "args": { "style": "short" },
      "weight": 1
    }
  ]
}
```

A bare array of the same steps is also accepted. Every step needs a `method` and its target: `tool`, `uri` or `prompt`. The optional keys are `args` (for tools and prompts), `meta` (the request's `_meta`), `name`, and `weight`, a positive number that defaults to `1`.

```bash
mcp-inspector --cli <server> --method tools/call \
  --load --load-scenario scenario.json --load-duration 30 --load-concurrency 20
```

`--method tools/call` stays on the command even though two steps call no tool, because it selects the load mode. `--tool-name` is absent: the scenario replaces it, along with `--tool-arg`, `--tool-args-json` and `--tool-metadata`, and passing any of them is refused. All three steps share the run's connections and bounds.

Of every 10 calls started, exactly 7 are searches, 2 are resource reads and 1 is a prompt request, interleaved. The Inspector picks steps by smooth weighted round-robin, not at random, so a second run is comparable with the first.

The summary's top-level totals cover the whole mix, and those are what thresholds judge. A `steps` array lists each step's `name`, `method`, `target` and `weight`, then the same counts, rates, latencies and messages for that step alone.